A colleague sent Priya a file ending in .mcpb and said it would let Claude Desktop talk to their lab's analysis scripts. She looked through the list of available tools in the app, found nothing with that name, and isn't sure what to do with the file.

The file is a custom desktop extension, a packaged local MCP (Model Context Protocol) server. Custom extensions are installed from the file itself rather than from the directory:

1. In Claude Desktop, go to Settings > Extensions.
2. Click "Advanced settings" and look for the Extension Developer section.
3. Click "Install Extension…".
4. Select the .mcpb file and follow the prompts to finish installing it.